Confirmation of a purchase stays with the customer, who reviews a staged summary inside your app and confirms it there. When the store relies on a hosted checkout, the model never carries the link, since the URL comes from your back end and is rendered by the host. This checkout hand-off is the design used by the shopping agent in Claude for commerce, an open-source reference implementation for commerce agents on Claude.